The system prompt of a Claude Managed Agents (beta) agent with dynamic workflows enabled should say two things: which tasks in its domain call for a workflow run (a background program that runs many agents) and which small tasks it should do itself. A contract-review agent uses this prompt:

```text
You review contracts. When you're asked to review more than a few contracts, start a workflow run that reads them in parallel and combines the findings. Review one or two contracts yourself, without a run.
```

Reserve runs for tasks that need them, since every agent in a run uses tokens. Dynamic workflows are not available on Amazon Bedrock.